Group mappings, in a Claude Enterprise organization that uses SCIM provisioning, set members' roles and seat tiers from the groups synced from the identity provider. Enabling them triggers a manual sync that updates the full list of members and groups. From then on the mapping enforces roles and seat tiers for both new and existing members, and an admin can't override those values manually. All groups should be assigned before saving, because a member left out of a role group mapping is removed from the organization.